A logistics company's dispatch assistant has a batch of messages under review. The team saved its answer from Windows PowerShell 5.1 yesterday morning. No error arrived, yet the matter still appears unresolved.

In Enterprise Frontier Safeguards (beta), that request to investigate messages is a Safety Case, and the answer is a response file. Anthropic sends no word when a response file is invalid. If `status.type` in the Safety Case file still reads `open` a day after writing, check the response against the validity rules and replace it.

Here the likely cause is the byte order mark that Windows PowerShell 5.1 adds, which invalidates the file. Other rules to verify include these:

- The file name's ID matches `case_id` and starts with `rvc_`.
- The file has no unlisted fields and no duplicate keys.
- It is plain JSON of at most 256 kB.
- It uses the bucket's default encryption.